**Q: Zoom Video SDK on the web: what order do the setup calls go in?**

Create the client, initialize it, join, then get the media stream. The session join pattern example in the Zoom plugin's video-sdk skill, a partner-built plugin in the anthropics/knowledge-work-plugins GitHub repository, writes the lifecycle order as `createClient() → init() → join() → getMediaStream()`. Its shortest form looks like this, with placeholder strings for the session topic, token and display name:

```javascript
const client = ZoomVideo.createClient();
await client.init('en-US', 'Global', { patchJsMedia: true });
await client.join('topic', 'JWT', 'User');
const stream = client.getMediaStream();
```

Both `init()` and `join()` are awaited before the next step runs. The media stream is the object that the example later uses to start and attach video, and it comes last.